`forceLoginMethod` and `forceLoginOrgUUID` are Claude Code managed settings that restrict login to a particular organization. Administrators deploy them to require that developers' claude.ai logins belong to the Claude for Enterprise organization that has Zero Data Retention (ZDR) enabled. This matters because ZDR covers only requests that authenticate into a ZDR-enabled organization, and a session signed in with a personal account is not covered.